**Worked example: reading a Skills pipeline's token summary**

Token efficiency is one of the main claims of the Claude Cookbook notebook "Claude Skills for financial applications" (October 15, 2025): Skills need roughly 90% fewer tokens than manual instructions. Its Python reporting pipeline, run on `claude-sonnet-5-5`, lets you see what your own run consumes. A dictionary starts at zero, and the `usage` values of each step's response are added to it.

```python
pipeline_tokens = {"input": 0, "output": 0}

# after the PowerPoint step (the Excel and PDF steps do the same)
pipeline_tokens["input"] += ppt_response.usage.input_tokens
pipeline_tokens["output"] += ppt_response.usage.output_tokens
```

Suppose the steps report the following counts. These numbers are invented to show the arithmetic and are not measurements.

- Excel: 4,000 input tokens and 3,000 output tokens
- PowerPoint: 3,500 input tokens and 2,500 output tokens
- PDF: 2,000 input tokens and 1,001 output tokens

After the third step, `pipeline_tokens["input"]` is 9,500 and `pipeline_tokens["output"]` is 6,501. The summary prints both totals and then their sum, 16,001.

The last line of the token summary is the average per document:

```python
(pipeline_tokens['input'] + pipeline_tokens['output']) // 3
```

Because `//` is integer division, 16,001 over three documents prints as 5,333, with the fraction dropped. The divisor matches the three documents that the pipeline creates.

This summary measures only the Skills run and contains no baseline with manual instructions, so it does not itself reproduce the 90% comparison. Tracking token usage across different document types is one of the experiments that the notebook suggests.